Code that parses plugin marketplaces from the Claude Enterprise Plugins API can meet a value it doesn't recognize, because the API passes a not-yet-named value through as stored. A synchronization outcome, for instance, might be something other than `success`, `in_progress`, `failed_content`, `failed_transient`, `failed_auth` or `failed_limits`. In List Plugin Marketplaces responses this behavior applies to three fields: `sync_status`, `source` and `default_installation_preference`.